**Questions and Answers: Legora and Genspark**

Legora and Genspark are two of the six companies featured on Anthropic's Problem Solvers page. One serves legal teams and the other offers a workspace for business.

*What does Legora do?*
Anthropic's page calls it the AI-native operating system where legal teams can autonomously plan, execute, review and complete complex legal work end-to-end. Max Junestrand is the co-founder and CEO. He says that interpreting law is one of the oldest jobs in the world.

*What does Junestrand mean by tides and boats?*
The tide stands for the progress that comes with new models. Past technology changes gave the legal industry only incremental ways of working, and Junestrand's strategic bet is that each new model release "raises the tide" significantly. He said Legora is thinking a lot about how to build "the boats on top of that rising tide," so that its system gets better with every new model released.

*What is Genspark?*
Genspark is an all-in-one AI workspace for business. Co-founder and CTO Kay Zhu built it on the belief that AI should free people to follow their heart.

*Why did Genspark choose Claude?*
Zhu picked Claude for its reasoning capabilities. He described the contrast this way: "With every other model, we had to predefine every step. Anthropic's model changed everything about how we build." The statement reports Genspark's own experience and does not identify a model version.

*What does Zhu think sets a company apart?*
He believes that in a market moving this fast anyone can build, and that the team is what makes the difference.